Does a service that already carries a SPIFFE identity also need a static key to call Claude? Not if it holds a JWT-SVID, because that JWT can be exchanged for a short-lived Anthropic access token. This works when SPIRE issues it, when Idira Secure Workload Access issues it, and when some other conformant issuer does. The Claude API feature that performs the exchange is Workload Identity Federation.